The Claude Academy course "Building with the Claude API" has 8 quizzes in total. Seven of them close a module: accessing Claude with the API, prompt evaluation, prompt engineering techniques, tool use with Claude, features of Claude, Model Context Protocol, and agents and workflows. The Final Assessment is also marked as a quiz and brings the count to eight. A completion badge is the last item in the course outline.